A communications officer at a city library system has to produce a summer reading poster and a presentation for the board. His organization uses Claude Desktop on third-party (3P), and he wants to know whether that version includes anything for visual work of this kind, and whether it is past the trial stage.

It includes two features that fit: Design and Slides, for making designs and slide decks with Claude. The Claude changelog announced that both are now generally available in Claude Desktop on third-party (3P). He can use Design for the poster and Slides for the board presentation. The announcement covers the 3P version of Claude Desktop specifically, which is the one his library runs, and it gives the status as general availability.